Readers who want to know what motivates the Model Context Protocol's Tool Annotations Interest Group, which explores how tool annotations enable safe, usable agentic systems, can turn to a blog post that the group's charter points to. That post, which lays out the framing for the effort, is titled "Tool Annotations as Risk Vocabulary". Its address on the MCP blog is https://blog.modelcontextprotocol.io/posts/2026-03-16-tool-annotations/.